An advisor who wants more after a portfolio review may be offered an alternative approach beside the draft plan: contributions only, or rebalancing to the band edge instead of to target. Also available, where the run supports them, are a current-against-proposed comparison in Advisor Center and three further reads on the portfolio that Step 2b built, covering thematic and factor exposure, concentration and flagged issues, and a wealth projection. An advisor whose request concerned an upcoming client meeting is also pointed to /pre-meeting. These are the closing offers of the portfolio-rebalance-review skill in Anthropic's Claude for Financial Advisors plugin.